During an outage of your key management service, some Claude Platform requests are retried without any action from you. Those automatic retries end at one of two points: the workspace's customer-managed key (CMEK), the key you hold to encrypt its data, becomes available again, or the batch expires. This behavior belongs to the Message Batches API. The Messages API instead returns a 503 `cmek_key_unreachable` error that you can retry. Enterprise Frontier Safeguards, one route to CMEK, is in beta.